**Annotated listing: a Java FAQ bot that calls Claude Opus 4.6 on Amazon Bedrock**

This program uses Anthropic's Java SDK against Bedrock's `bedrock-runtime` endpoint. It authenticates with a bearer token, which Bedrock accepts instead of AWS credentials.

```java
import com.anthropic.bedrock.backends.BedrockBackend;
import com.anthropic.client.AnthropicClient;
import com.anthropic.client.okhttp.AnthropicOkHttpClient;
import com.anthropic.models.messages.MessageCreateParams;
import software.amazon.awssdk.regions.Region;

void main() {
    AnthropicClient client = AnthropicOkHttpClient.builder()
        .backend(BedrockBackend.builder()                     // (A)
            .apiKey("your-bearer-token")
            .region(Region.US_WEST_2)
            .build())
        .build();

    MessageCreateParams params = MessageCreateParams.builder() // (B)
        .model("us.anthropic.claude-opus-4-6-v1")
        .maxTokens(1024)
        .addUserMessage("Hello!")
        .build();

    client.messages().create(params).content().stream()        // (C)
        .flatMap(block -> block.text().stream())
        .forEach(textBlock -> IO.println(textBlock.text()));
}
```

**(A)** The backend object is what points the client at Bedrock. Here the token and the region are both written in code. The other option is `.backend(BedrockBackend.fromEnv())`, which picks the token up from the `AWS_BEARER_TOKEN_BEDROCK` environment variable.

**(B)** The parameters name the model, cap the output at 1024 tokens and add one user message. Models numbered 4.6 or lower don't support API version `2026-10-21` on Bedrock. The latest SDK sends that version by default, and such requests can return a 400 error, so pin the SDK to a version from before that default.

**(C)** The call to `client.messages().create(params)` sends the request. The `flatMap` step pulls the text blocks out of the response content for printing.

Two likely extensions need the Bedrock-compatible form. If the bot gains a long, repeated prompt worth caching, mark it with explicit cache breakpoints. Prompt caching is supported on `bedrock-runtime`, but automatic caching through the top-level `cache_control` field is not. If the bot needs a second model as a backup, build the client-side fallback pattern, since this endpoint doesn't support server-side fallback through the `fallbacks` parameter.